**Does Claude for Manufacturing give me a new dashboard file every morning that I have to save over the old one?**

For two pages per site, no. The Claude for Manufacturing plugin, found in Anthropic's claude-plugins-official GitHub repository, keeps an Operations dashboard and a Quality dashboard live for each site. Both are published to the Claude artifact store, and every later run updates the same artifact in place. The user is not handed a fresh copy to save over the previous one. That update-in-place design covers only those two dashboards. If the artifact tools are unavailable or a call fails, the run falls back to giving the page in the conversation.